A developer at a logistics firm, Tunde, is writing validation code for an assistant that pages through a wide table of shipments in a web browser. He needs to know which fields a request to move the page must carry and which may be missing.

In the beta Messages API on the Claude platform, the browser toolset's `scroll` action takes an input called `BetaBrowserScrollInput`. Two fields are required: `scroll_direction` and `target`. Two are optional: `scroll_amount` and `tab_id`. The direction is one of four strings, `"up"`, `"down"`, `"left"` or `"right"`, so sideways movement across his wide table is covered too. The `target` is a coordinate in the viewport.

An input that moves the table to the right and uses one optional field:

```json
{
  "scroll_direction": "right",
  "target": {"type": "coordinate", "x": 500, "y": 300},
  "scroll_amount": 2
}
```

Tunde's validator should reject an input that lacks either required field.